**The `async_tools` argument of `client.beta.sessions.create()`**

`async_tools` enables the Claude Managed Agents (beta) feature that lets an agent work while tool calls run. In the Python SDK it sits beside the IDs of an existing agent and environment:

```python
session = client.beta.sessions.create(
    agent=agent.id,
    environment_id=environment.id,
    async_tools={"type": "enabled"},
)
print(session.id, session.async_tools.type)  # sesn_01... enabled
```

The printed line holds a session ID that begins with `sesn_` and the value `enabled`. Java and PHP call the field `asyncTools`, while C# and Go use `AsyncTools`.